Opening a finished results page to check it exposes the checker to everything embedded there. In an eval hillclimb on a Claude app, the checker is the session proposing changes, which reads no transcripts and must stay away from held-out test content. So although that session generates its custom hillclimb results page with a script, the script gives no protection if it embeds test-split material; such files are linked instead.